Claude Mythos 5.1 stands alone among the Mythos models in being listed for classifier refusals on both Bedrock platforms, Amazon Bedrock and Amazon Bedrock (bedrock-runtime). These refusals are Messages API responses in which a safety classifier has declined the request, and their status is Available. Claude Models on Google Cloud and Microsoft Foundry (hosted on Anthropic) list the model too. Claude Platform on AWS and Microsoft Foundry (hosted on Azure) do not have it in their lists.